**I assumed the items in `resp.Content` were interfaces and wrote `block.(anthropic.TextBlock)`. Why is that the wrong approach?**

Each item is a `ContentBlockUnion`, and in the Claude Go SDK (`github.com/anthropics/anthropic-sdk-go/v2`) that type is a flattened struct. The assertion belongs on the value returned by `block.AsAny()`, which gives you the actual variant. From there, use a checked assertion when you care about one kind of block, or a type switch when you handle several, such as text and `anthropic.ToolUseBlock` (a request from the model to run one of your tools).

```go
for _, block := range resp.Content {
    switch variant := block.AsAny().(type) {
    case anthropic.TextBlock:
        fmt.Println(variant.Text)
    case anthropic.ToolUseBlock:
        fmt.Println(variant.JSON.Input.Raw())
    }
}
```